**The wait time limit covers one `wait` call**

The time limit in async tools on the Claude Messages API, set by `timeout_seconds` and `max_wait_seconds`, bounds a single wait. It is not a deadline for the tool call that Claude is waiting on. After the application answers an expired wait, a model such as `claude-opus-5-6` can call `wait` again, and the tool call stays running. An application that wants to give up on work that never finishes has to end that call early.